When several hooks run as an agent team teammate in Claude Code finishes its turn, one of them may block so that the teammate keeps working while another wants it to stop. The teammate goes idle in that conflict if a hook returns `{"continue": false, "stopReason": "..."}`, and the explanation given in `stopReason` shows up in that teammate's transcript. This output is one of the decision controls of the `TeammateIdle` hook event, and it takes priority over a block from your other `TeammateIdle` hooks.